Social Posts Skills - Automations.app, a plugin in the Claude marketplace, is described by its listing as instruction-only. The listing's wording is "Instruction-only; no built-in network client or telemetry." That statement closes the description of the plugin's 15 platform-neutral Agent Skills for organic social posts, and it rules out two things as built-in parts: a network client and telemetry.